Word count limits are a weaker tool for controlling the length of a Claude API response than limits on sentences or paragraphs. The reason is that large language models (LLMs) count tokens, not words. A prompt that requests an exact number of words, or sets a word maximum, is therefore less effective than one that says "in 2 sentences" or asks for a single paragraph.